An agent loop is a sequence of Claude API turns in which whatever the model wrote earlier returns as input on each later turn. The consequence for cost is that a token of output is paid for when it is written and again on every turn that follows. Length therefore compounds over a run. Prompts for such agents should request the answer someone will actually read, not the one that merely looks thorough.